**How to work through the first three modules of "Claude with Google Cloud's Vertex AI"**

These steps follow the opening part of the Claude Academy course "Claude with Google Cloud's Vertex AI", which teaches how to access Claude through Vertex AI and build with it.

1. Go to academy.claude.com and open the course.
2. Start with the module "Accessing Claude with the API". Take "Accessing the API" and "Vertex AI Setup", then "Making a request".
3. Finish that module with its remaining lessons, which are multi-turn conversations, system prompts, temperature, response streaming, controlling model output and structured data.
4. Move on to "Prompt evaluation", where "eval" is short for evaluation. After the introductory lesson, study a typical eval workflow, then generating test datasets, then running the eval.
5. Take the two grading lessons in their listed order: model based grading first and code based grading second.
6. Set aside 3 minutes for the quiz on prompt evaluation. It is quiz 2 of 9, and it directly follows the code based grading lesson.
7. Continue to "Prompt engineering techniques", the module placed right after prompt evaluation. It opens with a lesson called "Prompt engineering".
8. Study the four technique lessons of that module: "Being clear and direct", "Being specific", "Structure with XML tags" and "Providing examples".

Evaluation precedes prompt engineering in this sequence, so you meet test datasets and grading before you meet the prompting techniques.